A materials chemist starting a new group has drafted his own planning checklist: brainstorm, list what might go wrong, define what counts as success. It has gaps, and it says nothing about what to do when experiments stall.

The Scientific Problem Selection skill for Claude offers a fuller workflow, with five activities:

- generating ideas through structured "intuition pumps"
- rigorously assessing risk via assumption analysis
- selecting appropriate success metrics
- strategically fixing parameters
- navigating decision trees when projects encounter adversity

The first three match his checklist items. Fixing parameters and navigating decision trees add what he lacked, and the decision trees address the moment a project runs into trouble. The workflow is based on Fischbach et al., 2024. He can upload the skill as a zip file in Claude.ai or install it in Claude Code with plugin commands.